The `policy_categories` field of a response file, your team's written finding on a Safety Case in Enterprise Frontier Safeguards (beta), depends on `determination`. With `violation`, supply one to four categories that you confirmed, each only once. Take them from the Safety Case's own `policy_categories`, or use `other` if none fits. With `no_violation`, omit the field or send an empty list.

```json
"determination": "violation",
"policy_categories": ["other"]
```